**Role ARN for an AWS role in Claude Tag**

**Role ARN** is the field that names the IAM role in an AWS role connection for Claude Tag's federated agent access, the feature that lets Claude in Slack channels reach outside systems under the organization's agent identity. The value must be a commercial-partition IAM role:

```
arn:aws:iam::<account>:role/<name>
```

Roles in AWS GovCloud and AWS China aren't supported. Each role can be connected only once in an organization.